Access through a gateway, Claude for Government, and an organization's HIPAA configuration each rule out Code Mode, the experimental Claude Code feature that has Claude make several tool calls from one piece of JavaScript. Eligible access includes a Claude subscription or a Console account. Cloud providers also qualify, among them Amazon Bedrock, Google Cloud's Agent Platform, and Microsoft Foundry, provided Claude Code is at v2.1.331 or later. Users who reach a provider with an Enterprise Admin Console sign-in face a further restriction: Agent Platform, or Amazon Bedrock without the Mantle endpoint.